A chief operating officer at a travel company has two complaints: new features take days to release, and only the engineers seem to benefit from AI tools that write code. She asks what improvement is plausible on each.

Anthropic's 2026 Agentic Coding Trends Report makes a claim about both. On speed, it says teams that master agent coordination across the software development lifecycle can ship features in hours instead of days. The condition is getting AI agents to work in coordination throughout the lifecycle of building software. On reach, it says companies that extend agentic coding, meaning coding done by AI agents, beyond engineering teams to less technical roles stand to unlock productivity gains across their entire organization.

These are Anthropic's claims, each tied to its condition. They give her two levers to examine: coordination within engineering, and access for less technical staff.